**Troubleshooting: an MCP server is missing from a Code session in Claude Desktop on 3P**

Start by finding where the server comes from, then compare it with the organization's Claude Desktop configuration keys. The policy produced from those keys decides which MCP servers load.

**The user added it with `claude mcp add`, in `~/.claude.json`, or in the project's `.mcp.json`.** These are definitions on Claude Code's side. Look at `managedMcpServers`. One entry that isn't `policy-only` is enough for the Code session to skip all user-defined servers. In that setup, managed servers and plugin-bundled servers still appear, which explains why only the user's own servers are gone.

**A plugin's remote server connects, but its local one doesn't.** This pattern matches `isLocalDevMcpEnabled` set to `false` while `allowedPluginMcpServers` is unset. The session then refuses local (stdio) servers from marketplace plugins and user-installed plugins, along with local servers that users define themselves. Plugins that the organization requires or installs automatically keep their servers.

**The server ships inside a plugin as an `.mcpb` or `.dxt` file.** On Claude Desktop 20.10192.0 or later, check for `isDesktopExtensionEnabled` set to `false` or `isDesktopExtensionSignatureRequired` set to `true`. Either one keeps such bundled servers from starting in Code sessions.

**The problem began after an edit to `deniedPluginMcpServers`.** Inspect the value for mistakes. If it isn't a list, or if the app can't read one of its entries, the app sets `deniedMcpServers` to a list holding only `*`. That pattern matches every URL.